**This one has me puzzled. In Claude Code I set a hook with `"if": "Bash(git push *)"`, and it fired when Claude ran `echo $(date)`. There's no git anywhere in that. Bug?**

That is expected behavior. The `if` field filters a hook by tool name and arguments, and how it treats a Bash command depends on the shape of the pattern. A pattern that specifies more than the command name, such as `Bash(git push *)`, runs the hook anyway whenever the command contains `$()`, backticks or `$VAR`. Your `echo $(date)` contains `$()`, so the hook ran.

A pattern with only the command name acts differently: `Bash(git *)` does not fire on `echo $(date)`, since no subcommand matches `git *`.